Customer-managed encryption keys (CMEK) on Claude Platform on AWS are available with AWS KMS keys only. Keys from Google Cloud KMS or Azure Key Vault cannot be registered. The KMS key must be single-region and must live in the same AWS account and region as the workspace it is attached to. Its key policy must grant access to the `aws-external-anthropic.amazonaws.com` service principal.